**My app renders the suggestions from `present_suggestions` on the hosted commerce-agents shopping agent. They're display-only, so I can skip replying to that one, can't I?**

No, and skipping it leaves the session waiting. With Anthropic's commerce-agents shopping agent on Managed Agents (beta), each `agent.custom_tool_use` event is a presentation tool call, and every one needs a reply, `present_suggestions` included. Handling a call takes four steps. Validate the payload against `shopping_agent/tools/presentation.py`. Fill in titles, prices and order data by id from your own systems, using `shopping_agent/enrichment.py` as the reference join. Render the result. Then reply with a `user.custom_tool_result` so that the session can continue.